`.env` format is the syntax for environment variables on a Claude Code cloud environment: each line holds one `KEY=value` pair.

```text
NODE_ENV=development
LOG_LEVEL=debug
DATABASE_URL=postgres://localhost:5432/myapp
```

Plain values like these need no quotes. If you wrap a value in a matching pair of quotes, the quotes are not included in the value. Two kinds of values should be quoted: those that span multiple lines and those containing `#`. In an unquoted value, `#` begins a comment, and everything after it on the line is dropped.